**Only selected roles is on and nobody is inspected**

*Zero prompts reaching our server. I figured our custom role with All capabilities would be covered automatically.*

Broad access doesn't opt a role in. While the Inference hooks **Inspect** setting in Claude Enterprise is **Only selected roles**, a custom role whose **Capability access** is **All capabilities** or **All generally available** is treated like any other role: it counts only if you select it.

Silence at your AI security server can also come from membership. If no member who is set to **Custom roles** holds a selected role, then no member is inspected at all. Add the role in the selector under **Inspect**, and confirm that at least one person assigned to it is set to **Custom roles**.